Something went wrong right after a landscaping company's developer changed how Claude's requests reach the crew-scheduling server on Kubernetes. A new pod has appeared, it doesn't start properly, and he can't tell which log holds the reason.

His deployment is the Helm install of an MCP tunnel in Claude Enterprise. The proxy is the part of the tunnel stack that passes requests on to MCP servers, and proxy errors such as `refused inner TLS handshake` appear in the proxy's log. Startup is the exception to remember on Helm: a new pod logs its startup errors in the container named `check`, so that container's log is where he looks.

When he finds the faulty setting and edits it, for example in `values.yaml`, he still has to apply the change to the deployment.